`vault_ids` is the session-creation parameter that attaches vaults to a session in Claude Managed Agents (beta, header `managed-agents-2026-04-01`). A vault is the collection of third-party credentials associated with one end user, and `vault_ids` takes a list of vault IDs. In this Python SDK example, `client` is the API client, and `agent`, `environment` and `vault` were created earlier:

```python
session = client.beta.sessions.create(
    agent=agent.id,
    environment_id=environment.id,
    vault_ids=[vault.id],
    title="Alice's Slack digest",
)
```

The spelling changes by language: `vaultIds` in Java, `vaultIDs` in PHP, `VaultIds` in C# and `VaultIDs` in Go.